**How conversation text can leave through a click in Claude Desktop on 3P**

Text from a conversation in Claude Desktop on third-party (3P) can travel to an outside site inside the address of a web link, with no prompt shown to the user. A prompt does appear when no click took place, and for certain links, for example those whose address is roughly 150 characters or longer. Versions earlier than 19.28495.1 prompt for each such link everywhere but in a project chat. The unprompted case occurs when the user clicks inside a drawing, meaning a chart, diagram, or question form that Claude drew in the conversation.